# Troubleshooting Claude Desktop on Windows after v20.24353.0

These entries cover behavior that changed with Claude Desktop v20.24353.0, released on 2027-01-05.

**Hardware acceleration is off, and nobody turned it off.**
On most Windows PCs, the release made the app turn hardware acceleration off after three graphics crashes in quick succession. Uncheck Help > Troubleshooting > Disable Hardware Acceleration to get it back.

**Claude Setup doesn't install.**
Check whether it was run with `--exe`. As administrator, Claude Setup with that flag stopped installing in three situations: in a scheduled task without a desktop, on another account's desktop, and as SYSTEM. Run it as SYSTEM without `--exe` instead, which installs the package for everyone.

**A Code hook doesn't run, or a tool call is blocked.**
Look at the hook's file type. A hook that is a `.sh` file became dependent on Git Bash in this release. When Git Bash is missing, the hook doesn't run, and if it is a `PreToolUse` hook (one that runs before a tool call), its tool call is blocked. Installing Git Bash supplies what the `.sh` hook needs, but there is a step to take first: set `shell` to `powershell` on every hook written for PowerShell. Otherwise those hooks can stop blocking.

**Pressing Enter allowed a folder instead of canceling.**
This is the intended behavior. Sending a message with a folder brings up a question about folder access, and the release made Enter allow the folder on both Windows and macOS. On Windows, Enter used to cancel, and the message wasn't sent.